**`allowedPluginMarketplaces` entry for Salesforce**

`allowedPluginMarketplaces` is the key in Claude Desktop's managed configuration or bootstrap response through which an admin adds the Salesforce plugin marketplace. It is the route for organizations using MDM or a bootstrap server rather than the Enterprise Admin Console. The Salesforce entry points to the GitHub repository `salesforce/salesforce-skills` at the ref `claude-prod-ga`:

```json
{
  "source": "github",
  "repo": "salesforce/salesforce-skills",
  "ref": "claude-prod-ga"
}
```